**Switching an MCP server between local and remote mode**

Port 3000 is where the example server listens over HTTP unless `PORT` says otherwise:

```typescript
const port = parseInt(process.env.PORT || '3000');
```

HTTP is used only when the `TRANSPORT` environment variable equals `http`, in which case the server runs streamable HTTP for remote use. With `TRANSPORT` unset or set to anything else, it runs over stdio for local use. This environment-based choice closes the complete example in Anthropic's Node/TypeScript MCP Server Implementation Guide, part of the mcp-builder skill and written for projects that already depend on SDK v1.